Take the 19 models that the Claude API lists for programmatic tool calling and drop Claude Mythos Preview; 18 remain. Among them are Claude Mythos 5, 5.1, and 5.2, plus the 15 Fable, Opus, Sonnet, and Haiku models. All can call your tools from code run in a container through the Messages API. That 18-model list is the one used by two platforms together: Claude Models on Google Cloud (Anthropic managed) and Microsoft Foundry (hosted on Anthropic).